**Cowork in the cloud** is a setting that an owner on an Enterprise plan has to turn on before members can use Claude Cowork on the web and mobile in the legacy Claude interface. The legacy interface is the one whose message box shows separate **Chat** and **Cowork** options. In that same interface, Team plans have Cowork on the web and mobile as a beta.